**Where to find the parameters of an MCP tool**

To learn which arguments a particular MCP tool takes when working with the TypeScript Agent SDK, consult the tool schema of the MCP server that offers it. Parameters are decided server by server, and two servers can expect entirely different fields. The SDK reflects this by typing all MCP tool arguments as an object whose keys can be any string and whose values are `unknown`, with no restriction on either. That unconstrained type, written `{ [k: string]: unknown }`, is `McpInput`.